**Q: I'm new to threading and working through the Claude Cookbook memory tool notebook. Claude mentions a "traditional" way to fix the scraper. What does that look like?**

That is Option 1, a thread lock. In the tutorial (May 22, 2025), Claude Sonnet 4.6 (`claude-sonnet-4-6`) reviewed a multi-threaded Python `WebScraper` and proposed protecting its shared lists with a lock, an object that lets one thread at a time into a block of code. The lock is created in `__init__`, and the appends to `self.results` and `self.failed_urls` go inside `with self.lock:`.

```python
import threading

# in __init__
self.lock = threading.Lock()

# in scrape_urls(), for each completed result
with self.lock:
    if "error" in result:
        self.failed_urls.append(result["url"])
    else:
        self.results.append(result)
```

Claude's actual recommendation was Option 3, collecting results in the main thread.